Years after his last participant visit, a site investigator still holds the trial files and has heard nothing about them. He wonders whether he must work out the disposal date himself or whether someone will tell him.

The example wording on records retention in section 10.1.9.2 of FDA-Clinical-Protocol-Template.md, part of the clinical-trial-protocol skill in Anthropic's anthropics/healthcare repository, assigns that job to the sponsor. It reads: "No records will be destroyed without the written consent of the sponsor, if applicable. It is the responsibility of the sponsor to inform the investigator when these documents no longer need to be retained." Under a protocol that adopted these sentences, he keeps the files until the sponsor notifies him, and where sponsor consent applies, he needs it in writing before destroying anything. This is customizable example text, so his own protocol's wording may differ.